A freelancer building a scheduling agent for yoga studios is connecting it to a calendar service's MCP server. His first thought is to generate a token that lasts a very long time, store it once, and forget it. The calendar service also supports OAuth.

When a service offers OAuth, the preferred vault credential on Claude Platform is an `mcp_oauth` credential that includes a refresh token, chosen over a long-lived static token. A vault credential stores the secret for an outside service such as an MCP server. In the Anthropic Terraform provider (beta), it is the `anthropic_beta_vault_credential` resource.

Two details apply when he sets it up. The resource's secret arguments are write-only, so Terraform never stores them in state or plans, and their variables should be declared with `ephemeral = true`. The credential's `mcp_server_url` must also equal the URL in the agent's `mcp_servers` entry, since matching is by URL alone.